Testing the integration, or pinning the tool list where that is supported, is advised on every model with preserved thinking when tools arrive from an MCP server. Models judge a list that changes between requests differently. Thinking blocks from Claude Opus 5.5 and Claude Fable 5.1 are not considered edited, whereas Claude Fable 5.2 blocks are. Pinning belongs to the MCP connector and is described under "Pin an MCP server's tool list" at `https://platform.claude.com/docs/en/agents-and-tools/mcp-connector.md`.